A developer on a treasury team reviews a TRES Finance ledger link meant to show activity on two blockchains. He expected to see the chain filter written twice, once per chain, and an explicit "off" for spam.

Neither belongs there, according to the tres-ledger-link skill in the TRES Finance plugin for Claude Code. Multi-select filters, which accept several values, join them with commas under one key:

```
?platforms=ethereum,bsc
```

Repeating the key is never allowed:

```
?platforms=ethereum&platforms=bsc
```

The comma between distinct items is the literal delimiter, while a comma inside a single value is encoded.

Boolean filters such as `showSpam` and `missingFiat` appear only when they are `true`. A link never contains `=false` on a boolean, because `false` is already the default. To leave `showSpam` off, the link simply omits it.